Suppose a team deletes tool recaps from its system prompt and drops a few schemas while users are midway through Claude API conversations. Those running conversations lose their prompt cache, and on models that run the preserved-thinking check their earlier thinking blocks turn invalid, because `system` and `tools` have changed underneath them. Limiting the rollout to conversations that start afterward avoids both costs; if the harness cannot do so, the costs should be reported as part of the change. For tools, the arrangement that remains valid is declaring them at the start with `defer_loading`.